**Terraform complains that "organization_id differs from the value that Terraform's state keeps." I suspect I mistyped the ID the first time. Can I correct it now?**

Not on your own. In the Google Cloud Storage setup for customer-owned storage in Enterprise Frontier Safeguards (beta), the answer to this message is to pass the values from your first `terraform apply`. The same fix covers "Instance cannot be destroyed."

So work out which run had the mistake. If the first apply's `organization_id` was right and the later command differs, rerun with the first apply's values. If the first apply's `organization_id` was wrong, change nothing and contact your Anthropic account team. Don't remove `prevent_destroy` from the file to get past the error, because changing what the file created can lose data or end Anthropic's access to your bucket.